**Q: What happens to Claude Duet when my paid plan lapses? I've got scheduled tasks in there and I'm not sure if it all gets wiped.**

It isn't wiped. After your paid Claude plan ends, you can't open Claude Duet, and your scheduled tasks are put on hold. Anthropic keeps your Claude Duet data so that it's there if you resubscribe. If you'd rather Anthropic didn't keep it, delete your Claude Duet data before the plan ends. For a cancelled Pro, Max, or Ultra subscription, the plan ends at the close of the current billing period, so make that decision before then.